**Reading a failed deployment run, field by field**

In Claude Managed Agents (beta, `managed-agents-2026-04-01`), a scheduled deployment tries to create a session whenever its cron schedule fires. Each try, good or bad, is stored as a deployment run, so a failure stays visible even though no session exists to examine. Here is one that failed:

```json
{
  "type": "deployment_run",
  "id": "drun_01abc124",
  "deployment_id": "depl_01xyz",
  "trigger_context": { "type": "schedule", "scheduled_at": "2026-05-09T00:00:00Z" },
  "session_id": null,
  "error": { "type": "environment_archived_error", "message": "environment `env_01abc` is archived" },
  "agent": { "type": "agent", "id": "agent_01ghi789", "version": 3 },
  "created_at": "2026-05-09T00:00:01Z"
}
```

- `type` labels the object as a `deployment_run`.
- `id` carries the `drun_` prefix. It is the value to place in `GET /v1/deployment_runs/{deployment_run_id}`, and the value that `deployment_run.*` webhook events deliver under `data.deployment_run_id`.
- `deployment_id` points to the parent deployment.
- `trigger_context` says the schedule caused this attempt and gives the scheduled time.
- `session_id` is null because session creation was rejected. On a successful run it names the new session, which you then track through the event stream or webhooks.
- `error` explains the rejection. Here the `type` is `environment_archived_error`, and the `message` names the archived environment.
- `agent` records the agent's `type`, `id` and `version`, in this case version 3.
- `created_at` is the record's creation time.

To gather all records like this one for a deployment, filter the list with `has_error`. In Python that is `client.beta.deployment_runs.list(deployment_id=deployment.id, has_error=True)`; in TypeScript it is `client.beta.deploymentRuns.list({deployment_id: deployment.id, has_error: true})`.